An agent built with the Claude Agent SDK can keep to a team's coding style, build commands and architecture decisions without those details being pasted into every prompt. Write them once in the project, and have the SDK read them into context when the session starts. The places to write them are `CLAUDE.md` and the markdown files under `.claude/rules/`, and they load when `"project"` is among the values of `settingSources` (TypeScript) or `setting_sources` (Python).

```typescript
import { query } from "@anthropic-ai/claude-agent-sdk";

for await (const message of query({
  prompt: "Help me refactor the auth module",
  options: { settingSources: ["project"] }
})) {
  if (message.type === "result" && message.subtype === "success") {
    console.log(message.result);
  }
}
```